Most of the time, a revised Home Screen widget from Claude installs with no action from the user. The exceptions are a revision that needs more access and a revision to a widget fed by a scheduled task or a chat. Either one makes the custom widget show "Update," and the user taps it and then confirms with "Allow" or "Update" in the Claude app. Custom widgets are a Claude for iOS beta for Pro, Max, and Ultra plans.